Shift supervisors at a ski resort want to ask one assistant about everything: written snow reports, the lift manufacturer's manuals, morning opening checklists and typed radio logs. Every answer must point back to its origin, and the developer is unsure whether all of it should be flattened into one format.

It need not be. Citations on the Claude API, available on all active models, accept three document types, and each has its own strength:

- **Plain text** is for prose and simple text documents, which covers the snow reports.
- **PDF** is for PDF files containing text, such as the manuals. A scan without extractable text can't be cited.
- **Custom content**, a list of blocks that the developer supplies, is for lists, transcripts, special formatting, or more granular citations. Checklists and radio logs belong here.

Each item travels as a `document` block with `"citations": {"enabled": true}`.